Two of Lena's tested configurations for a document-summarising tool finish level, and the least expensive model seems to score as high as anything else. How should the result be reported? Anthropic's eval-audit-and-sweep skill, from the "Picking the Right Model" workshop in anthropics/cwc-workshops, addresses both cases in its guidance on stating a sweep recommendation. A sweep compares cells, each a combination of model and inference parameters, on quality per dollar and per second. If two cells are genuinely tied, Claude should say so and name the tiebreaker, which is usually latency or the user's cost sensitivity. If the cheapest model already hits the ceiling, Claude should state that explicitly; the skill calls this the most actionable finding a sweep can produce.